**Why resending in a new thread succeeds where continuing failed**

It can seem odd that an async tool result refused a moment ago goes through once the full conversation is sent in a fresh thread. The two request types of the Claude Messages API's beta message threads differ in what they take. Continuing may reject a result with a 404, whereas starting a thread admits every result that a threadless request would. Replay relies on this property of the create request.